**Q: My usage tracker adds up `usage.output_tokens` from every `message_delta` event in a Claude Messages API stream. A colleague says that's a bug. Aren't deltas supposed to be increments?**

Your colleague is right. Despite the event's name, the token counts in the `usage` object of `message_delta` are cumulative, meaning each value is a running total. Overwrite your stored number with the newest one instead of adding:

```python
if event["type"] == "message_delta":
    output_tokens = event["usage"]["output_tokens"]
```

That Python assumes parsed JSON events. The same cumulative rule applies to `input_tokens`, `cache_creation_input_tokens` and `cache_read_input_tokens`, each of which can be null, whereas `output_tokens` is always a number. This `usage` object also includes `output_tokens_details` and `server_tool_use`, both nullable.